A tester on a document-translation tool needs expected results for one case: a translator rewrites an earlier instruction and the thread is resent, stored reasoning included. The tool calls Claude Sonnet 5.5 and Claude Opus 5.5.

Both models run the prefix check, which verifies that the conversation before a replayed thinking block is unchanged. An edited history produced the same three outcomes on each, selected by `prefix_mismatch_behavior`, when observed on 2026-09-29 for Claude Sonnet 5.5 and 2026-09-23 for Claude Opus 5.5:

| Setting | Result |
|---|---|
| `"error"` | 400 |
| `"drop_block"` | block dropped, reason `prefix_binding_mismatch` |
| unset | `thinking_mismatch_allowed` entry |

Send the preserved-thinking beta header so the entries are reported. One exception needs its own test: Claude Sonnet 5.5 with thinking type `"between_tools"` has no `drop_block`, because adding `block_binding` returns a 400.